Before her team adds a new tool for app store graphics, an engineering lead at a fitness startup asks a simple question: what exactly gets added, and what outside address does it talk to?

The AppScreens plugin for Claude lists its contents on its marketplace page. It has one connector, named Appscreens, which connects to api.appscreens.com. It also has six skills: app-release-prep, appscreens, screenshot-ab-test, screenshot-audit, screenshot-inspiration and screenshot-reference-match. In order, these prepare an App Store or Google Play release, create editable screenshots, plan A/B tests, review existing screenshots, gather published examples into a design brief, and rebuild a reference image as editable layers. Some actions are described as needing AppScreens connected, such as previewing and applying listing text or creating an Apple product page optimization test.